Someone at your company may have applied for the Enterprise Frontier Safeguards (EFS) beta on Claude Platform on AWS before you got involved. In that case, the application's page decides your next move: **Finish setup** takes you to the terms, and its absence means waiting for the decision. The sign of an existing application is **View** on the Verification Portal's **Enterprise Frontier Safeguards** card. A portal you can't open, or a lack of access that stays unexplained, goes to support or your Anthropic account team.